**Hearing about EFS approvals and withdrawals**

An approval from Anthropic, a withdrawn approval, a feature turning `inactive`, and the platform ending Enterprise Frontier Safeguards (EFS) for a customer are all examples of moments when Anthropic notifies a platform that offers EFS on Claude Platform. The notification means only that the customer's status might be different now. It reaches the platform's subscribed webhook endpoint as an event of type `user_profile.program_status_updated`.